A developer builds a coding assistant that writes whole source files through a `make_file` tool. The editor pane stays blank until a large parameter is complete. She also switches between Claude models by task and worries that a fix will work on only one of them.

Fine-grained tool streaming fits, and it is available on every Claude model. It sends a tool's input to the client as Claude generates it, with no server-side buffering or JSON validation. Supported models include `claude-opus-5-6`, `claude-sonnet-5-6` and `claude-haiku-5-5`, so her tool definition needs no per-model branch.

She enables streaming on each Messages API request and adds this field to the `make_file` definition:

```json
"eager_input_streaming": true
```

The fragments can add up to invalid JSON, so her client accumulates them and guards the parse.